Real City Map Design for Minecraft is a plugin, made by Pagespool, that appears on the Claude marketplace. Its listing describes a simple exchange: the user names a town and receives a Minecraft world containing that town's real streets, houses and hills. The pitch opens with the words "Walk down your own street in Minecraft". A disclaimer accompanies the description, stating that the plugin is not an official Minecraft product and is not approved by or associated with Mojang or Microsoft.